**Do task commands go through the proxy?**

Running `pip` or `curl` in a task on a Linux device produces a direct connection, because Claude Desktop on 3P applies no proxy to those commands there. A Mac or Windows device behaves differently: a proxy pinned with `egressProxyUrl` or `egressProxyPacUrl` comes first, and the OS proxy settings apply when nothing is pinned. With a pinned proxy auto-configuration (PAC) script, the sandbox evaluates the script for each request itself. The environment these rules govern is the sandboxed shell.